A setup token reaches a Helm or Argo CD install of a Claude Enterprise MCP tunnel through standard input, without being echoed, during replacement of a setup-created certificate authority (CA):

```bash
kubectl -n mcp-tunnel delete secret tunnel-setup --ignore-not-found
(
  printf 'Setup token: '; read -rs TOKEN; echo
  [ -n "$TOKEN" ] && printf %s "$TOKEN" |
    kubectl -n mcp-tunnel create secret generic tunnel-setup \
      --from-file=setup-token=/dev/stdin
)
```

Success prints `secret/tunnel-setup created`. In `values.yaml` or the Argo CD Application, confirm beforehand that `setup.skip` isn't `true`, that `tunnel.domain` has a value, and that `certificates` contains nothing except `setupTokenSecret` pointing at `tunnel-setup`.